A criminal defense clinic supervisor trusts his third-year students and is short on time. He asks whether he can let the strongest of them send things to the court, or deliver hard news to a client by letter, without passing through him.

The `/legal-clinic:build-guide` skill in the legal-clinic plugin (anthropics/claude-for-legal repository) does not allow that setting. Its review-gate table, which lists who must check each kind of work product, marks three rows "always supervisor — cannot override":

- client letters giving substantive advice or bad news
- draft filings to a court or agency
- status updates to a court

The skill calls these gates non-negotiable and says such items always route through the supervisor per the clinic's supervision structure. It tells Claude to flag them as fixed. The gates he can adjust are the routine ones, such as internal memos and appointment letters.